# Worked example: a `.env` file for Zoom RTMS with Video SDK sessions

A developer is setting up Zoom RTMS for Video SDK sessions and wants to validate incoming events. She works from the RTMS reference in the partner-built Zoom plugin for Claude, which is published in the GitHub repository anthropics/knowledge-work-plugins.

Her first decision is the credential mode. The reference advises picking either OAuth or Video SDK credentials for each deployment, so she picks Video SDK and leaves OAuth credentials out of this deployment.

Video SDK RTMS mode requires two variables, and she copies both from the Video SDK app credentials in Zoom Marketplace. `ZOOM_VIDEO_SDK_KEY` is for RTMS with Video SDK sessions. `ZOOM_VIDEO_SDK_SECRET` is for Video SDK session authentication and signing.

Because she validates events, a secret token for event signature verification is required too. The reference names this variable `ZOOM_SECRET_TOKEN` or `WEBHOOK_SECRET_TOKEN`, and she uses the second name. The value comes from Event Subscriptions -> Secret Token in Zoom Marketplace.

Connection tuning is optional, so she keeps the reference's seven tuning variables commented out. Her file, with values omitted, looks like this:

```bash
ZOOM_VIDEO_SDK_KEY=
ZOOM_VIDEO_SDK_SECRET=
WEBHOOK_SECRET_TOKEN=

# Optional connection tuning
# RTMS_CONNECTION_TIMEOUT_MS=
# RTMS_CONNECTION_MAX_ATTEMPTS=
# RTMS_CONNECTION_RETRY_DELAY_MS=
# RTMS_RECONNECT_MAX_ATTEMPTS=
# RTMS_RECONNECT_BASE_DELAY_MS=
# RTMS_KEEPALIVE_INTERVAL_MS=
# RTMS_KEEPALIVE_TIMEOUT_MS=
```